**How to Audit an Agent Harness for Parts to Remove**

Anthropic's April 2026 article on agent harness design describes the harness as the scaffolding around a model, made up of the loop, tools, context management and guardrails, which turns raw intelligence into a working agent. Designing one means deciding what belongs in it and what can come out as models improve. These steps apply the article's arguments to an existing Claude application.

1. **Trace where tool results go.** Look for results that enter Claude's context window only to be handed to the next tool, or where just a small slice matters. A whole table loaded to reason about one column is Anthropic's example. Processing such results as tokens can be slow, costly and unnecessary.
2. **Review hard-coded filters.** They can tackle that problem, but the harness keeps an orchestration decision that Anthropic considers Claude better positioned to make.
3. **Provide a code execution tool.** A bash tool or language-specific REPL lets Claude write code for tool calls and the logic between them, deciding what to pass through, filter or pipe onward. Only the code's output enters context, and orchestration shifts from harness to model. Anthropic reasons that code is a general way to orchestrate actions, so a strong coding model is also a strong general agent.
4. **Check the system prompt.** Pre-loaded task-specific instructions don't scale across many tasks: every token depletes Claude's attention budget, and rarely used instructions are wasteful. Skills address this. Each skill's YAML frontmatter is pre-loaded as a short description, and Claude can call a read file tool to disclose the full skill if a task calls for it.
5. **Consider context editing.** Anthropic calls it the inverse of skills, because it selectively removes stale or irrelevant context, such as old tool results or thinking blocks.